At a community radio station, Jamal prepares background notes with a script that has Claude read web pages through the Claude Messages API. He expected the response to carry citations for the pages, found none, and wonders whether something is broken.

Nothing is broken. On the `web_fetch_20250910` web fetch tool, citations are disabled by default. An entry like his, with only a type and a name, leaves them off:

```json
{"type": "web_fetch_20250910", "name": "web_fetch"}
```

The setting that he needs is the optional `citations` field, which holds the citations configuration for fetched documents. It belongs on the web fetch tool's own entry in the `tools` array, next to `type` and `name`, and it takes a `CitationsConfigParam` object or null. Jamal has to configure that field explicitly to change the default.